**Can the tool sign out senior administrators?**

A developer building an on-call console for a shipping port wonders whether it must exclude high-ranking accounts. One target is an owner, another manages memberships, and a third is the top account holder at a partner company.

All three can be signed out. On the beta Claude Enterprise Admin API endpoint `POST /v1/organizations/users/{user_id}/sign_out`, a key with the `write:members` scope works on everyone except this organization's primary owner. That covers owners, members with the `membership_admin` role, and members whose custom roles include the permission to manage owners.

Only the member's role in the calling organization counts. Someone who is the primary owner of a different organization can therefore be signed out through this one.

Owners and the primary owner can do the same by hand with **Sign out everywhere** on the Members page of claude.ai organization settings, though an owner can't use it on their own account.